Cache diagnostics narrows a prompt cache miss on the Claude API down to one part of the request. It compares a request with the previous one, identified by that earlier response's `id`, and can locate the divergence in any of these places:

- the model
- the system prompt
- the tools
- the message history

Prompt caching works only when the beginning of a prompt is byte-for-byte identical to a recent request, so learning which of the four parts differs shows you where to look in the code that builds your requests.